# How to make a Claude Code Bash check block when its script breaks

Suppose a project script inspects each Bash tool call before Claude Code runs it. On most events, a hook that fails or times out doesn't stop the action, so a missing script would let every command through. These steps close that gap in Claude Code v2.1.295 or later.

**1. Register the hook.** `PreToolUse` fires before a tool call. Put this in `.claude/settings.json`:

```json
{
  "hooks": {
    "PreToolUse": [
      {
        "matcher": "Bash",
        "hooks": [
          {
            "type": "command",
            "command": "node",
            "args": ["${CLAUDE_PROJECT_DIR}/.claude/hooks/check-command.js"],
            "onFailure": "block"
          }
        ]
      }
    ]
  }
}
```

**2. Test it before writing the script.** With `check-command.js` absent, ask Claude to run a Bash command such as `ls`. The call should be blocked, with an error containing `failed; blocking because onFailure is "block"` followed by node's own error output. A timeout produces `timed out` in place of `failed`.

**3. Compare with the default.** Remove the `onFailure` line and repeat the request. The missing script is now a non-blocking error, and `ls` runs. Put the line back afterward.

**4. Write the script with the right exit codes.** A command hook counts as failed when it can't start, for example because the script or executable doesn't exist, or when it exits with any code except 0 or 2. Printed JSON doesn't rescue it: a script that outputs `permissionDecision: "allow"` and then exits 1 has still failed, and with `"block"` set the call is blocked. Exit 0 whenever the script returns a JSON decision.

The same setting works on `http` hooks, and on `mcp_tool` hooks from v2.1.328.